**I thought wrapping a value in `JsonValue` let me send unsupported values for any body field. Why does the Anthropic Java SDK throw `AnthropicInvalidDataException` when I try it on `maxTokens`?**

The technique has exceptions, and you hit one. Passing a `JsonValue` (the SDK's general JSON type) to a builder method normally sets a documented body parameter to an undocumented or unsupported value. On a Messages request, it fails for `model`, for `maxTokens`, and for a non-null `thinking` value.

The SDK itself reads those values before the request goes out. As a result, both `create()` and `createStreaming()` throw an `AnthropicInvalidDataException`.

Give `maxTokens` an ordinary number, as in `.maxTokens(1024L)`. If you need a model that has no constant, call `of()` on the `Model` class.